A tax-minded advisor wants to see what a client paid for each purchase of a fund before considering any sales, and her firm keeps its data in Addepar. Whether she gets that detail depends on her firm's deployment.

The portfolio-rebalance-review skill in Anthropic's Claude for Financial Advisors plugin states that cost basis and lot-level fields are not confirmed to exist on every Addepar deployment. It tells Claude to pass a tax-lot value in `groupings` only if the live tool schema actually documents one. If the schema doesn't support it, or the returned columns don't include cost basis, Claude is told to say so explicitly rather than present fabricated lot data. That finding also feeds the review's "Completeness" gate. If her deployment lacks the fields, the advisor should expect a plain statement of the gap in place of lot figures.